Because method names and the set of available methods shift from one Zoom Video SDK release to another, an Android project should fix its SDK version for each release train. The wording "Expect method additions/renames across releases; pin SDK version per release train" comes from the Android versioning reference in the Zoom plugin for Claude, in anthropics/knowledge-work-plugins.